**Does the Compliance API's project delete clean up our self-hosted runners as well? Sessions left build output on them.**

It doesn't. For a claude.ai project in the new projects experience, Delete project leaves in place the files that the project's sessions wrote to self-hosted runners, and the same goes for files they left on users' computers. Artifacts that the sessions published also remain after the call.

What the endpoint targets is the project, its remote sessions (some of which can remain), its attachments, and the memory that Claude keeps for it. The build output on your runners falls outside that, so plan its cleanup as a separate step. Calling the endpoint requires a Claude Enterprise organization and a Compliance Access Key with `delete:compliance_user_data`.